**Tools, connectors and available context in Claude**

Tools and connectors in Claude are token-intensive, meaning they use many of the tokens in which the context window is measured. The context window is the amount of content Claude can take in. For users on paid plans (Pro, Max, Ultra, Team, Enterprise), being mindful of how many tools and connectors are active helps maximize the context that remains available.